Company sign-in for Claude Code is available to organizations that run Claude Code through their own LLM gateway. Admins set it up through device management. People then sign in through the organization's identity provider, and no `apiKeyHelper` script is involved. Anthropic shipped this admin feature the week of December 14–18, 2026, and listed it among the week's highlights.